**Q: I came across "AWS Web Search" in the Claude marketplace. What is it, exactly?**

AWS Web Search is a plugin listed in the Claude marketplace at claude.com/marketplace/plugins/aws-web-search. Its job is to give Claude current, cited web results. Those results come from a web index that Amazon operates, and they are served through your own AWS account. The listing's one-line summary reads: "Current, cited web results for Claude from an Amazon-operated web index, served through your own AWS account." The listing page carries an "Add to Claude" link.